**"Run Tool" or "Execute Tool"**

A developer testing a Model Context Protocol (MCP) server in the browser with the Python MCP SDK may see either of two labels on the button that calls a tool. The label depends on the version of the interface, since the two versions differ in appearance. "Execute Tool" belongs to version 2 of the MCP Inspector, and "Run Tool" belongs to version 1.